A product built on the Claude API might include a real-time component, tasks handed to subagents, intelligent processing at high volume, or a deployment on a tight budget that still needs strong reasoning. Those are example use cases for Claude Haiku 5.5. The same product might also fix bugs, generate targeted code, analyze data, create content, understand visual input, or use tools agentically. Those are example use cases for Claude Sonnet 5.6.